A Go client that builds normally and then fails on each Claude API call may be holding two credentials. In the Anthropic Go SDK v2 (API version `2026-10-21`), look for any pair among `option.WithAPIKey`, `option.WithAuthToken`, `option.WithConfig`, `option.WithProfile` and `option.WithFederationTokenProvider`, and keep one:

```go
client := anthropic.NewClient(option.WithAPIKey(apiKey))
```

Check also for the result of `anthropic.DefaultClientOptions()` among the arguments. Those defaults are already applied, and repeating them turns an environment credential into a passed one. The error surfaces on requests because `anthropic.NewClient` has no error return.